Claude Cowork runs in different places depending on how Enterprise members reach it. Used as a separate option, it runs locally by default on each user's machine, with code execution sandboxed in a kernel-isolated environment. Its infrastructure requirements therefore differ from those of claude.ai. On the web and mobile, Claude Cowork sessions run in Anthropic's cloud. In the unified Claude experience, which brings Chat and Cowork together, work that needs to run code or use files also runs in Anthropic's cloud.